"Outlooks and perspectives" is Chapter 06 of Anthropic's 2026 State of AI Agents report. It gathers forecasts from leading services providers, including Accenture, Boston Consulting Group (BCG) and Deloitte, and said that these firms see 2026 as marking the transition of AI agents from pilots to production systems. The chapter also drew on Anthropic's 2025 Economic Index, which it said shows that shift already underway.